The Claude for Manufacturing artifact style guide, `shared/artifact-style.md`, places part numbers and work order numbers in the monospace font. Its reasoning is that they are identifiers and not prose, so a reader has to be able to separate near-identical strings at a glance. The guide illustrates the point with two example part numbers, `PN-4471-B` and `PN-4471-8`.